**Keeping a full Claude reply after streaming it in PHP**

*From a backend developer:* I stream Claude responses with the Anthropic PHP SDK, and afterwards I need the complete reply for a conversation record. My plan is an array of fragments plus `implode()`. Anything better?

*Answer:* Skip the array. The SDK ships `Anthropic\Lib\Streaming\MessageAccumulator`, a helper that takes the stream's events and builds the finished message. That message includes tool input that has already been parsed, the stop reason and the usage. One caution: tool input that isn't valid JSON comes back empty, so validate it before running a tool. With `$stream` from `$client->messages->createStream` (named parameters, SDK v0.5.0+):

```php
use Anthropic\Lib\Streaming\MessageAccumulator;

$accumulator = MessageAccumulator::forMessages();
foreach ($stream as $event) {
    $accumulator->accumulate($event);
}
if (!$accumulator->isComplete()) {
    throw new RuntimeException('The stream ended early');
}
$message = $accumulator->message();
```